`BetaManagedAgentsSessionAsyncToolsEnabledParams.builder().build()` is the whole expression needed for the async tools value of a Claude Managed Agents (beta) session, with no builder fields set. The Java SDK class comes from `com.anthropic.models.beta.sessions`. Giving the built object to `.asyncTools(...)` on `SessionCreateParams.builder()` turns async tools on for the session being created.

```java
import com.anthropic.models.beta.sessions.BetaManagedAgentsSessionAsyncToolsEnabledParams;
import com.anthropic.models.beta.sessions.SessionCreateParams;

var params = SessionCreateParams.builder()
    .agent(agent.id())
    .environmentId(environment.id())
    .asyncTools(BetaManagedAgentsSessionAsyncToolsEnabledParams.builder().build())
    .build();
```